# The Zoom Whiteboard MCP skill: purpose, endpoints and tools

The partner-built Zoom plugin in the GitHub repository anthropics/knowledge-work-plugins helps Claude plan, build and debug Zoom integrations. Among its skills is `zoom-mcp/whiteboard`, which guides Claude in working with the plugin's bundled Zoom Whiteboard MCP connector. MCP (Model Context Protocol) is the protocol through which Zoom's Whiteboard server offers its tools. The skill covers four subjects: authentication, endpoints, ID mapping, and tool workflows such as `list_whiteboards` and `get_a_whiteboard`. It is meant to be chosen over general Zoom MCP guidance when a request is specifically about Whiteboard MCP, and its front matter sets `user-invocable: false`.

Zoom's Whiteboard MCP server can be reached over two transports:

| Transport | URL |
|---|---|
| Streamable HTTP (recommended) | `https://mcp-us.zoom.us/mcp/whiteboard/streamable` |
| SSE (fallback) | `https://mcp-us.zoom.us/mcp/whiteboard/sse` |

The bundled connector looks for its bearer token in the environment variable `ZOOM_WHITEBOARD_MCP_ACCESS_TOKEN`. The plugin's other bundled Zoom connectors use variables of their own, such as `ZOOM_MCP_ACCESS_TOKEN`.

The skill lists eight tools as the current Whiteboard MCP tool surface:

- `list_whiteboards`
- `get_a_whiteboard`
- `create_a_whiteboard`
- `create_a_whiteboard_by_script`
- `create_a_whiteboard_for_brainstorming`
- `create_a_whiteboard_for_meeting_summary`
- `create_a_whiteboard_for_strategy_analysis`
- `update_a_whiteboard_metadata`

Because some MCP clients add a namespace to server tools in their UI, a tool may be displayed under a different label. The skill treats the raw names above as authoritative.